**Can I mark a work item stopped without waiting for the worker?**

*Sometimes I don't want to sit on `stopping` until the self-hosted Claude Managed Agents worker confirms. Is there a flag, and how do I write it in Go?*

Yes: pass `force: true` to the work stop call (beta), and the work item is marked `stopped` immediately, with no wait for the worker's confirmation. The Go form is:

```go
BetaSelfHostedWorkStopRequest: anthropic.BetaSelfHostedWorkStopRequestParam{Force: anthropic.Bool(true)}
```

Python uses `force=True`, C# uses `Force = true`, Java and Rust use `.force(true)`, and the CLI takes `--force`.

Know what the flag leaves unchanged. An in-flight tool call doesn't end any sooner, because the worker still learns of the stop only on its next heartbeat. An item can read `stopped` while a tool call is still running.